**Intake form guidance: requests for an MCP tunnel in Claude Enterprise**

Our infrastructure team reviews each request to deploy the MCP tunnel stack, meaning the Helm chart, proxy image and tunnel client image that Anthropic publishes together as a release. Fill in the four fields below. Each note explains what the reviewer checks.

**Field 1: Existing tunnel in claude.ai.** Open the tunnel's page and report what you see. Any of these marks a research preview tunnel:

- The page carries a **Beta** badge.
- The words **Beta token** appear.
- The **Connect tokens** section is absent.

If one applies, read "Upgrading from research preview" before you complete the rest of the form. Write "none" if you have no tunnel yet.

**Field 2: Release.** Give the Helm chart version, since releases are listed by it. Requests for anything below 3.0.0 are returned, because Anthropic's support begins at chart 3.0.0 and extends to later charts. That minimum can rise after Anthropic gives notice, so the reviewer confirms the current value.

**Field 3: Deployment method.** Choose Helm or Docker Compose. For Docker Compose, say whether you start from Anthropic's reference Docker Compose file, which was first published with release 3.0.0 on December 15, 2026.

**Field 4: Verification.** Name the person who will verify the release, and give a date earlier than the deployment date. Your answer in field 3 does not change this task, as the verification step is identical for Helm and for Docker Compose.